Files or code? A project on Claude Managed Agents can describe its agents and environments either way. If programmatic creation cannot be avoided, TypeScript setup code calls `client.beta.environments.create` and `client.beta.agents.create`; in production these never sit in the request path. Where there is a free choice, the recommendation is to write the definitions as version-controlled files and sync them with the `ant` CLI command `ant apply`.